**A research agent finds a new archive halfway through its work**

Midway through a literature survey, an agent built on the Claude Messages API learns of an internal archive it should search. No such tool existed when the first request went out, so `tools` doesn't list it. The application leaves `tools` alone, writes the search tool's full definition, and appends a system message carrying that definition. The block that delivers it is `tool_addition`, used by value. The capability is in beta, on the models that support mid-conversation system messages, and the request must include the `inline-tools-2026-09-15` header.